**Picking a connection method for an unlisted MCP server**

Suppose Claude needs to reach files or tools on your machine, handle sensitive enterprise data, or support work that requires offline capability, and the Model Context Protocol (MCP) server isn't in the Connectors Directory. Those needs point to a desktop extension, a local install in the Claude desktop app. If instead the target is a service hosted on the internet or a public API, add its remote MCP server by URL as a custom connector.